A budget tracker whose calculations run automatically, a financial forecast driven by working formulas, and a breakdown of sales data are all spreadsheet jobs that a person can ask the Claude app to do. Claude develops the Excel model directly and gives the workbook back to be edited further. The capability behind this is file creation, which lets Claude create and work with files such as spreadsheets in place of the user building them by hand.